`data_dir` in the config.toml of the Claude Science desktop app (now closed; Claude Science is in Claude) kept conversations, artifacts and workspaces in a managed location, for example a new folder covered by backup tooling.

```toml
data_dir = "<path>"
```

Setting the key didn't move anything: work already on the computer stayed in the old folder, and Claude Science stopped showing it. On macOS, the data folder should stay inside the member's home folder. The line had to sit at the top of the file, above the first line in square brackets.